A café owner has one electric car charger in the forecourt, and customers keep telling him that it starts and then cuts out. He is no electrician and wants to know the cause. His charger is on Monta, and he has the Monta plugin for Claude installed. The plugin's `monta-charger-troubleshooting` skill is built for his question: it finds out why a Monta charge point is failing by asking Monta AI about it. A charge point is the charger or charging station itself. The skill is meant for questions about why a charger, charge point or charging station fails, won't charge, keeps stopping or delivers no energy, and his complaint that the unit keeps stopping is on that list. The same plugin also has a `/diagnose` command that asks Monta AI why a charge point is failing.